Crash and error reports from Claude Desktop stop reaching Anthropic in two ways under the Enterprise Admin Console: an administrator turns them off on the **Telemetry & updates** page, or, with app version 20.3155.0 or later, the organization has certain data terms such as zero data retention. These reports are called essential telemetry. Product analytics, called non-essential telemetry, is stored by Anthropic unless it is turned off on that same page. Prompts and responses appear in neither category.